**Q: Why does Anthropic call rule changes risky for government IT teams, and why do new services stall?**

Anthropic addresses both problems on the page for its webinar "Claude Code for State and Local Governments." A mandated rule change to an agency's legacy system is, by Anthropic's account, a risk every time, because nobody is sure what else the change touches. The stall in new services comes from competition for the same people. The teams that maintain the old systems are also responsible for new digital services such as online applications, status portals and public dashboards. Anthropic says that this work sits in the backlog while the legacy estate, meaning the agency's collection of inherited systems, absorbs every available hour.